# Three help desk tickets: Claude Desktop SSH setup

Each ticket came from a user whose SSH remote session in Claude Desktop connected and then failed during setup. The device is the user's computer, and the host is the remote machine.

## Ticket 1: `[DOWNLOAD_BLOCKED]` with `(cli archive)`

*Card text:* `Check your proxy or firewall settings, or ask your IT team to allow <address>`

*Reply:* The marker `(cli archive)` means your device couldn't download the engine, whereas `(server binary)` would point to the remote server. This code means that something refused the download: a proxy, a firewall, or the download server itself. Typical forms are HTTP `403`, HTTP `407`, and certificate errors. If our network blocks `downloads.claude.ai`, we need to allow it. Should that be refused, you can install Claude Desktop with the offline installer, as long as your SSH hosts run Linux on x64 or arm64.

## Ticket 2: `[DOWNLOAD_GOT_WEB_PAGE]`

*Card text:* `Sign in to your network or ask your IT team to allow <address>`

*Reply:* Your device received a web page where it expected the download. The network's sign-in page and a proxy's block page are two examples. Sign in to the network if it asks you to. If a block page is the cause, send it to us so that we can allow the address.

## Ticket 3: `[NO_INSTALL_RESULT]`

*User's guess:* "Probably the firewall again."

*Reply:* This code is an install error, not a download error. It reports that the install step printed no result. One cause is a home directory on the host that is mounted `noexec`, so we are asking the host's administrator to check how yours is mounted.